Lex, an AI-powered writing platform, based its decision to use Claude partly on qualitative improvements in user experience. Founder Nathan Baschez explained in Anthropic's case study: "We focus on how the advice impacts users emotionally. It's like casting the right actor - Claude's 'voice' matched the brand and user experience we wanted to create."